**Q: When a Claude model refuses and a fallback model answers, does the fallback see what the first model was thinking?**

It doesn't. Take a conversation on a model with preserved thinking, such as Claude Fable 5.1, where the feature determines which thinking blocks from earlier turns are usable. After a refusal, none of the permitted fallback models can read the refusing model's thinking, so the fallback model answers without it.

The loss is temporary. Back on the model you originally asked for, that model reads both its own thinking and the fallback model's. Keep sending the whole conversation. A turn that holds a `fallback` block has its own rule about which blocks to leave out, so check that rule before sending such a turn back.